Amara, a travel writer, sends her public page on Claude to her brother, who isn't signed in. He says it loads, but her name and picture are missing.

That is how a public Claude profile works. Other people can see the username, name, profile photo, bio, links, achievements, collections (groups of artifacts), and the artifacts the owner has added, along with their view, reuse, and heart counts. People who aren't signed in can open the page too, but it doesn't show them the name, photo, or heart counts. Her brother's view matches the signed-out version.

If a reader abroad can't open it at all, location may be the cause, since profiles can't be viewed in some regions. Claude profiles are in beta on Ultra plans, and making one public requires a Pro, Max, or Ultra plan and isn't available in all regions.